Tomás is building an internal dashboard for an architecture practice, with a colored badge beside each colleague's Claude Academy course. He needs to know how many badges to design so that no record shows up blank.

The answer is four. In the Claude API's beta Academy Enrollments, where each enrollment shows one member's progress in one Claude Academy course, the `BetaAcademyEnrollmentStatus` type is one of four variants:

- `BetaAcademyEnrollmentEnrolledStatus` (enrolled)
- `BetaAcademyEnrollmentInProgressStatus` (in progress)
- `BetaAcademyEnrollmentCompletedStatus` (completed)
- `BetaAcademyEnrollmentWithdrawnStatus` (withdrawn)

Tomás had first sketched only "started" and "finished". That pair would have merged enrolled with in progress, which are separate variants, and left no place for withdrawn. He draws one badge per variant and gives his display code four matching branches.